**`GET` requests and the Activity Feed**

A `GET` request to the Claude Tag API (beta, for Claude Enterprise organizations) reads data and never adds an event to the Activity Feed. The same silence applies to a request that is refused before anything is stored. Both rules hold even while the Compliance API is on and the feed is recording other Claude Tag changes.